On Monday morning, an editor at a gardening magazine notices that visits from Google fell sharply and needs to explain why at the staff meeting. The Windsor.ai for Organic Traffic plugin for Claude has a slash command for this:

```
/find-traffic-drop
```

It finds the pages, queries or channel behind a drop in organic clicks or sessions. For a broader picture to bring to the same meeting, the plugin offers a second command:

```
/seo-report
```

This one produces an organic search report from Google Search Console covering top queries and pages, movers, branded share, and pages with high impressions and low CTR (click-through rate). The first command targets the cause of a decline, while the second surveys organic search performance more generally.